"Remote session" is a narrower term in the Compliance API than "session in the cloud." The remote session endpoints, for Claude Enterprise organizations, return sessions from four origins only: Cowork, Claude Tag, Claude Duet and the new projects experience. Claude Code cloud sessions, Claude Code cloud scheduled tasks among them, are not remote sessions and are not returned by the session endpoints, unless they belong to a project in the new projects experience, whose coverage is in beta.